**Questions and answers: the code-modernization live pane**

These answers concern the early-access progress pane of the code-modernization plugin for Claude Code, with function hooks turned on.

**Why did the pane not open?** It opens unprompted only under the fullscreen layout, at a terminal width of at least 144 columns, and after the workspace has an `analysis/` directory. It also stays closed once someone presses **hide** at its top.

**My terminal is narrower than 144 columns. Can I still see it?** Yes. A one-row bar above the prompt reports where the workspace stands whenever the pane is hidden or held back, and its **show pane** button places the pane at any width.

**Does the agent count include workflow agents?** It does. The fleet view tallies every agent loop making a tool call, even those the engine does not name, and shows how many are active and done and what the latest ones are doing.

**Two agents failed alike and the transcript said nothing. Why?** The transcript speaks up when the failure is a pattern for a fleet that size (three agents, or one in twenty), then once more at a fivefold spread. A bare exit code or malformed call never counts as a cause.

**A read missed a cited file. What happens?** If the path was taken from the workspace root, the pane's x-ray feature, which attaches analysis context to legacy reads, tells the read where the file sits under the legacy root; the pane lists each such read with a brief note. According to the pane's README, x-ray reads also keep the model from re-deriving three stages' results and from calling reachable code dead.